Python developers who connect to a Model Context Protocol (MCP) server themselves, such as a local stdio server, and want its types converted for the Claude API should first check their interpreter: version 3.10 is the minimum for the client-side MCP helpers. Those conversion functions are included in an extra of the Anthropic SDK named `mcp`, which this command installs:

```bash
pip install "anthropic[mcp]"
```